OpenShell 0.1.2 on Docker Desktop 29.8, running on Apple silicon, is the setup behind the NVIDIA OpenShell problems reported by the openshell-policy project, except where a report says differently. In that setup the gateway sat in a container with mTLS, the compute driver was docker, and the gateway, supervisor and sandbox images all carried the `:0.1.2` tag. Configuration came from `stack/openshell/`. These conditions are given at the top of openshell-policy's `ISSUES.md` in the anthropics/claude-quickstarts GitHub repository.